**Why a pinned agent that lists other agents rejects a model change**

A 400 error can greet a model upgrade in Claude Managed Agents (beta) when the agent lists other agents, shares an inference location pin with them, and the update doesn't mention that pin. Without such listed agents, the same omission goes through and the agent simply ends up unpinned. Either way the fix is to include the pin alongside the new model ID. The setting is `inference_geo` within `model` (`inferenceGeo` for Java and PHP, `InferenceGeo` for C# and Go).